A company sells a ticket-triage product to customers who run on different clouds. Its developer added a step that finds declined requests after each bulk Claude run and resends them to another model. The product manager asks whether this approach is ready for all of those customers or is still a preview.

The approach is the Claude Platform pattern for retrying refused batch requests: read an ended batch's results, pick out the `succeeded` entries with the stop reason `refusal`, and send them to a second model. It is listed as stable on each of these platforms:

- Claude API
- Amazon Bedrock
- Amazon Bedrock (bedrock-runtime)
- Claude Platform on AWS
- Claude Models on Google Cloud (Anthropic managed)
- Claude Models on Google Cloud (Google managed)
- Microsoft Foundry

For customers on any of these seven, the developer can answer that the status is stable.